**How to Fill the Blanks in Protocol Sections 10.4 and 10.6**

Some values in the guidance of the clinical-trial-protocol skill (Anthropic's anthropics/healthcare repository) are fixed, and others are left for each study to supply. When checking a preliminary draft from the skill, work through the open items in turn.

1. **Set the storage duration.** Section 10.4 asks for a stated period for stored specimens. The skill's examples are "Specimens stored for up to 15 years" and "indefinitely".
2. **Name the location.** Choose a biorepository or a sponsor facility.
3. **Pick a meeting frequency.** For a data and safety monitoring board (DSMB), the placeholder reads `[Quarterly/semi-annually/annually]`.
4. **Size the board.** The range is 3-7 independent experts, drawn from clinical, biostatistician and ethicist backgrounds.
5. **Enter the safety thresholds.** Excess serious adverse events (SAEs) appear as `[threshold-fold increase]` and specific Grade 4 toxicities as `>[X]%`. Deaths also need a threshold.
6. **Pre-specify the efficacy boundary.** Stopping for efficacy depends on crossing it.

Next, confirm that the fixed content is present.

- Futility is defined as conditional power under 20%.
- The DSMB has a formal charter, sees unblinded data in closed sessions and blinded data in open sessions, assesses benefit-risk, evaluates the stopping rules and recommends continuing, modifying or terminating.
- Participants can withdraw consent for future specimen use at any time and can request destruction, though data already generated may be retained.
- Re-contact for additional studies happens only for those who consented to it, and contact information is stored apart from specimens.